**`generate_embedding` applied to every chunk (RAG step 2)**

`generate_embedding` turns a piece of text into an embedding, a numerical vector representation. In step 2 of the RAG (Retrieval-Augmented Generation) flow in the Claude Academy course "Claude with Amazon Bedrock", a Python list comprehension calls it for every entry in `chunks`, the list of report sections produced in step 1. The step involves multiple API calls and therefore takes some time to complete.

```python
embeddings = [generate_embedding(chunk) for chunk in chunks]
```